**Questions and Answers About Using Attention with Claude**

*What does Attention collect, and where does it send what it finds?*

By the account in its Claude marketplace listing, Attention captures every call and email. The listing adds that Attention pulls out key insights and passes this intelligence to the user's other apps through an automatic sync.

*What can someone do once the Attention connector is added to Claude?*

The connector is the link that makes Attention usable from Claude. With it, a user can review scorecards, analyze the health of deals and create snippets that can be shared. The same user can query call transcripts from across the team and bring objections and trends to the surface.

*How are those requests made?*

All of them are made through natural language.

*Which tools come with the connector?*

There are ten, listed here in alphabetical order:

1. `ask_attention`
2. `create_snippet`
3. `get_call_details`
4. `get_org_overview`
5. `get_scorecards`
6. `get_team`
7. `get_team_members`
8. `list_reps`
9. `list_teams`
10. `search_calls`

*What outcome does the listing claim?*

It says that every customer conversation can be turned into three things: structured data, coaching opportunities and closed deals. It also says this happens without the user leaving Claude. The statement is the listing's description of the product.